# Support thread: "Was my remote job actually cancelled?"

**Question.** Our Claude Managed Agents session (beta, with async tools) calls an MCP server that reindexes a search cluster. The server runs that call as an MCP Task, meaning a call allowed to exceed the normal MCP tool time limit. Today the call ended with an error result. Can I assume that the reindex stopped and launch it again?

**Answer.** No. An error result tells you that Anthropic's server closed the call, and the work might still complete on the MCP server. Whether the MCP server was even asked to stop depends on the cause.

A cancel request is sent when:

- Anthropic's server ended the calling script, as happens at an interrupt.
- The task asked for input. Sessions have no way to give input to an MCP Task.

No cancel request is sent when:

- The call reached its time limit. An MCP Task call can stay open for 24 hours at most.
- Status checking broke down. Anthropic's server checks a task's status until it ends, and it closes the call if the MCP server rejects a check or checks keep failing.

Look at the job's state on your MCP server before starting a second reindex.

**Follow-up.** We also set a session budget. Could that explain it?

**Answer.** It could. At the budget's cap, new calls don't run, while open scripts and their open calls can generally continue and add to the list cost until they end. A call that you allow at the cap runs as well. MCP Tasks get different treatment: if they are the only calls running on a thread, the server cancels them, ends their scripts, and closes those scripts' open calls, including calls that wait on you.